**New here. I can see a skill in my list on claude.ai, but how do I switch it on? A guide said "Turn on" and I don't see that.**

The label varies. Read the skill's `SKILL.md` and other files first, because its instructions and scripts run as part of your conversation, and Anthropic doesn't review shared or self-uploaded skills.

Then, in claude.ai or the Claude desktop app, use either route. From the list, select **Turn on** or **Enable** on the skill's row or in its three-dot menu, whichever appears. Or open the skill and use the control at the top of its page, which is either a switch or an **Enable** button.